When every channel in a Slack workspace should be able to use a Claude Tag Bundle, attach the Bundle once at the workspace level, since a workspace attachment covers the workspace itself along with all of its channels. When use should stay confined to a single channel, attach it to that channel instead. Both attachments are made through the Claude API's beta Attach Bundle endpoint, `POST /v1/organizations/claude_tag/bundles/{bundle_id}/targets`.